The official Pipedrive connector, which links Claude to the Pipedrive CRM (customer relationship management system), needs no coding and no custom integrations, according to its listing in the Claude marketplace. On availability, the listing says that the connector is offered on all paid Pipedrive plans. Both points appear among the reasons it gives for using the official connector.